**Our designers live in Figma. Does the august connector for Claude have anything for that, and what are the tools for ordinary interviews?**

The august connector has two Figma-related tools, `ask_question_about_figma` and `get_figma_connection`. Its question and conversation tools include `ask_question`, `get_interview_transcript` and `list_conversations`. So the general `ask_question` tool has a Figma-specific counterpart in `ask_question_about_figma`. For background, august builds digital twins of a company's users, which its listing in the Claude plugin marketplace says are trained on the company's own data to respond as each person would. The connector lets you interview those twins one-on-one directly in Claude, in addition to running focus groups and surveys.